**Can Claude Cowork rerun our competitor matrix on its own so I don't have to remember each quarter?**

Yes, with a scheduled task. Either ask Claude to set one up or open Scheduled in the sidebar. An example request:

```text
Set up a scheduled task for every Monday at 9am: if a new quarter folder exists under Product/competitive, run /competitive-brief, write the matrix and gap brief there, and post a one-line summary of new exposed cells.
```

The check happens weekly, with the run conditional on a new quarter folder being present. `/competitive-brief`, a Product Management plugin skill you can customize, then re-browses your standing competitor set and writes the refreshed matrix and the list of unanswered releases to that quarter's folder.